**Setup's handling of a stored CA**

Setup for a Claude Enterprise MCP tunnel keeps a certificate authority (CA) that it finds already stored. The storage is the `mcp-tunnel` Secret on Helm and Argo CD (another install name replaces `mcp-tunnel`) and the `data/` directory on Docker Compose, where setup also writes its CA and the proxy's server certificate. Either location can hold a CA that is already on the tunnel, so neither should be deleted ahead of a rerun. This covers research preview tunnels on release 3.0.0 or later.